A financial journalist skimming a generated earnings preview looks for the part that lists what executives said and finds no such heading. That absence is deliberate in reports from the S&P Global plugin's earnings-preview-single skill. Its writing guidelines tell Claude to take 3-4 key management quotes from the most recent earnings call and weave them directly into the narrative as blockquotes. Claude is told not to create a "Key Management Quotes" section heading. The purpose is for each quote to flow naturally as supporting evidence for the point being argued. The journalist will find the executives' words as indented blockquotes within the thesis narrative, next to the claims they support.